An IT administrator, Henrik, prepared a training machine by cloning Anthropic's Agent SDK workshop (anthropics/agent-sdk-workshop) into a folder that he had made read-only. When the agent tries to remember something, it fails with "memory_store.json: Permission denied".

The workshop's memory system writes to the file `memory_store.json`, and that file lives in the same directory as the code. A clone in a read-only location leaves it nowhere to write, so memory won't work there.

The quick fix is to restore write permission. Henrik changes into the repo root and runs:

```bash
chmod -R u+w .
```

The command should be run from the repo root, because the trailing dot applies it to the current directory and everything beneath it.